A bookkeeper opens a report built by a colleague and sees a Claude credit top-up of "5000". She wonders whether someone spent five thousand dollars.

The number comes from the `platform_prepaid_credits_purchased` activity in the Claude API's compliance activity feed (`GET /v1/compliance/activities`), which records that prepaid credits were purchased for the organization. Its `amount_minor_units` field is the amount of credit granted, expressed in the smallest unit of the purchase's currency. The `currency` field gives that currency as an ISO 4217 code. When `currency` is "USD", the unit is cents.

```json
{
  "type": "platform_prepaid_credits_purchased",
  "amount_minor_units": 5000,
  "currency": "USD"
}
```

This record means $50.00 of credit. The report should read `currency` before converting the amount.